**A contractor without a Claude account got an answer in Slack**

Priya runs operations for a small design studio. One morning she saw a freelance illustrator mention Claude in the project channel and get a full reply. The studio had never given the freelancer a Claude seat, so Priya assumed something was misconfigured.

Nothing was broken. Claude Tag, the product that lets people work with Claude in Slack, is open by default: anyone in a connected Slack workspace can invoke Claude in channels, with or without a Claude account. The illustrator was a member of the workspace, and that was enough.

This default holds until an Owner of the Claude organization narrows it. If Priya wants fewer people to use Claude, she asks an Owner to set a restriction on the **Advanced** tab of the **Slack** page. The restriction on offer differs between Team and Enterprise plans.